A bad paging value produces two different messages in the Compliance API on Claude Platform, depending on where it was sent. On the chat and chat message endpoints, the text identifies the parameter that could not be decoded, as in `Invalid pagination cursor for 'after_id'`. On the Activity Feed, the text repeats the submitted value, as in `Invalid activity_id format: 'activity_invalid123'`; this appears when the value is not an issued cursor and not a well-formed activity ID either. Both are 400 `invalid_request_error` responses about `after_id` or `before_id`.